**Q: I was going to set `autoModeClassifierModel` to Claude Opus 5.5, since a newer model should make the best safety reviewer. Will Claude Desktop on 3P take it?**

No. The IDs for Claude Opus 5, Sonnet 5.5 and Opus 5.5 are ignored, so don't use them. This key sets the model for Claude Code's built-in Auto mode safety check until Anthropic ends that check, and the value has to meet these conditions:

- It is your provider's ID for an Anthropic model.
- If you set `inferenceModels`, the model is listed there and in any group's model list.
- Your provider accepts it. If the provider refuses the model, the check blocks every action it reviews.

Weaker models may allow what the default would block. Leaving the key unset lets Claude Code choose.